**Q: Before I add PopHIVE to Claude, I'd like to know what it exposes. How many tools does it have, and what are they called?**

There are seven. PopHIVE, the Claude marketplace plugin that provides harmonized US public health surveillance data from the Yale School of Public Health, lists these tools:

- `get_overview`
- `get_current_status`
- `get_trend`
- `get_map`
- `compare`
- `get_coverage`
- `get_data`

Six of the names begin with `get_`, and `compare` is the only one without that prefix. The data that PopHIVE covers spans respiratory disease activity, chronic disease prevalence, injury trends and childhood vaccination coverage across US states and counties.